**If editing history breaks Claude Fable 5.2 requests, am I stuck with a conversation that grows forever?**

You aren't. Claude Fable 5.2 uses preserved thinking, and changing an earlier message invalidates the thinking blocks after it, which makes the Messages API reject the request by default. Two methods shorten the history without that error. The first is context editing. The second is compaction, which summarizes the conversation, on one condition: it must keep no earlier turns after the summary. Check your compaction setup for that detail, since a version that retains some earlier turns behind the summary doesn't meet the condition. Outside these two methods, keep the history append-only.